While chatting with Claude Code about a release, Hana typed `go ahead and /deploy to staging`. Later she wanted to ask how that same procedure handles failures, without any chance of setting it off. She wondered what mentioning it in the middle of a sentence actually does.

For a Claude Code skill, a slash name written after plain text, as a separate word with no punctuation attached, runs nothing directly. It counts as her permission for that message. Claude can run the skill while it responds, and it judges from her wording whether she asked for that. To write about the skill without permitting a run, Hana leaves off the slash, as in "how does the deploy skill handle failures?" To run it directly, she puts `/deploy` at the start of the message.